**Sending Claude Agent SDK telemetry to a collector**

Shipping an agent's metrics and events to an OpenTelemetry collector is configured through the environment. For the Claude Agent SDK, five variables are exported. They name the collector address (`your-collector` below is a placeholder, shown on port 4317), select `grpc` as the protocol, and choose `otlp` as the exporter for both logs and metrics. The variable that turns telemetry on in the first place is `CLAUDE_CODE_ENABLE_TELEMETRY`, set to `1`.

```bash
export OTEL_EXPORTER_OTLP_ENDPOINT=http://your-collector:4317
export OTEL_EXPORTER_OTLP_PROTOCOL=grpc
export OTEL_LOGS_EXPORTER=otlp
export OTEL_METRICS_EXPORTER=otlp
export CLAUDE_CODE_ENABLE_TELEMETRY=1
```